**Cutting off one person's link between Claude and Microsoft 365**

A contractor's assignment wraps up, and the identity administrator wants Claude Desktop on his laptop to stop reaching Outlook and Teams.

For the Microsoft 365 connector in Claude for Government, there are two ways to end a member's sign-in. The first is to revoke the member's sessions in the Entra admin center. The second applies on the brokered sign-in path, where the operating system manages the work account: remove that account from the device, through Windows Settings (**Accounts > Access work or school**) or macOS Company Portal.

How quickly session revocation works depends on the app version and on Microsoft. With Claude Desktop 1.49585.0 or later, it takes effect within minutes where Microsoft's Continuous Access Evaluation applies. Where that doesn't apply, and on earlier Claude Desktop versions, it takes effect once the member's current access token expires.